**Where agent changes belong in the slide-deck eval workshop**

All iteration happens on one agent definition in the Eval-Driven Agent Development workshop (GitHub repository anthropics/cwc-workshops). Evolved agent definitions do ship with the repository, but CLAUDE.md, the workshop's instruction file for Claude, keeps them off limits until someone explicitly asks for them. When that happens, only their system prompt changes are carried over to the working agent, and the evolved agents are not deployed directly. Those evolved definitions sit in `solutions/`. The working agent is `resources/agent.yaml`, inside `resources/`, the directory that also contains the environment definition.